Since his team began exporting prompts and tool outputs with its traces, Gareth has seen very large records arrive at the collector, and he wants a ceiling on each one.

The setting for that is `traces.max_content_bytes` on the `anthropic_telemetry_destination` resource of the Anthropic Terraform provider. It is the most bytes of content that one exported span can contain, and it accepts values from 1 up to the API's maximum. Here it is set to an example value of 1000:

```terraform
resource "anthropic_telemetry_destination" "example_telemetry_destination" {
  endpoint_url = "https://gateway.example.com"
  workspaces   = { all = {} }
  traces       = { content_mode = "content", max_content_bytes = 1000 }
}
```

`null` sets no bound, so only the API's maximum applies, and leaving the setting out on create is the same as `null`. If Gareth picks a number above the maximum, the error states the maximum.